**AWS sign-in for Code sessions in WSL**

AWS sign-in, the method where each person signs in as themselves using the organization's IAM Identity Center details, supports Code sessions in Windows Subsystem for Linux (WSL) in Claude Desktop 20.10192.0 or later on Claude Platform on AWS. The WSL distribution must mount the Windows drive, which it does by default. A Claude Desktop version earlier than 20.10192.0 can refuse to start these sessions.